"What you asked for" is the second part of the fallback proposal structure in the proposal-builder skill of Anthropic's Small Business plugin. It is two or three sentences that restate the customer's need in the customer's own words, pulled from discovery (the earlier fact-finding about the job). The skill says this is not filler. Its reasoning is that customers scan for whether the vendor actually understood the job, and it claims that most proposals fail that test in the first paragraph.